**`client.beta.sessions.create` with a GitHub repository**

`client.beta.sessions.create` in the Anthropic Python SDK starts a Claude Managed Agents session, and its `resources` argument can mount a GitHub repository. The call needs the beta `managed-agents-2026-04-01`. Here `reviewer` is an existing agent, `env` is an Anthropic-hosted `anthropic_cloud` environment (self-hosted sandboxes don't clone GitHub repositories) and `GH_TOKEN` is a GitHub token.

```python
session = client.beta.sessions.create(
    agent=reviewer.id,
    environment_id=env.id,
    title="Cookbook audit",
    resources=[
        {
            "type": "github_repository",
            "url": "https://github.com/anthropics/claude-cookbooks",
            "authorization_token": GH_TOKEN,
            "checkout": {"type": "branch", "name": "main"},
        }
    ],
    betas=["managed-agents-2026-04-01"],
)
```